**We never created this service account**

*Auditing our workspaces. Each one that runs Claude Managed Agents shows usage under a `svac_...` ID, yet none of those IDs are among our service accounts. Did someone delete them?*

Nobody deleted anything. Anthropic creates one such service account in each workspace where Managed Agents (beta) sessions run, and usage from sessions started with a workspace key or by a deployment is reported under it.

It deliberately looks different from your own: it isn't listed with the service accounts that you create, and the Admin API's service account endpoints don't return it.

You can still find it on the Claude Console's Usage page. The **Account** filter lists it by its ID, and setting **Group by** to **API key** shows its usage under the label **Managed Agents**.